**Checking my understanding: starting or closing a Jira sprint over the API is done by updating the sprint's state with PUT?**

Yes. In the Jira Agile API, `PUT /rest/agile/1.0/sprint/{id}` updates a sprint, and its body can set `state` to `active` or `closed`. The same body also carries `name`, `startDate`, `endDate` and `goal`.

Creating a sprint is a separate call. The Jira API reference in the jira-api skill of Anthropic's claude-tag-plugins repository gives it as `POST /rest/agile/1.0/sprint`, with a body of `originBoardId`, `name`, `startDate`, `endDate` and `goal`. The creation body as listed has no `state` field, while the update body has no `originBoardId`. The path `/rest/agile/1.0/sprint/{id}` also accepts `GET` and `DELETE`.